`artifact_id` is the only path parameter of the Compliance API's Download Code Artifact Content endpoint, `GET /v1/compliance/apps/code/artifacts/{artifact_id}/content`. It is a string, and it holds the tagged ID of the Artifact whose current content should be streamed back, for example `cart_abc123`. If no Artifact with that ID exists, or the API key cannot read it, the endpoint answers with a `404`.

```
GET /v1/compliance/apps/code/artifacts/cart_abc123/content
```